**Approximate distinct counts in `chat_metrics`**

`distinct_conversation_count`, `distinct_projects_used_count`, `distinct_shared_artifacts_viewed_count`, `distinct_skills_used_count`, `distinct_connectors_used_count` and `distinct_files_uploaded_count` are fields of the claude.ai `chat_metrics` object returned by `GET /v1/organizations/analytics/users` (Claude Enterprise plan, `read:analytics` scope). Each is typed as a number or null. In date-range mode, which a request enables with `starting_date`, their values are approximate, with a typical error under 2%. On aggregated rows where a distinct count cannot be computed, they are null.